**Breaking one conversation on purpose**

Silence from the Claude API is ambiguous: either a harness never edits history, or the preserved-thinking check, which binds `thinking` blocks to their original conversation on models like Claude Sonnet 5.5, never ran. Sabotaging a conversation deliberately and watching the API flag it resolves the doubt. That takes a fresh thinking block from a single-turn exchange, one faithful replay and one replay with a modified opening user message. The Python script `drop_block_probe.py` performs this sequence as its self-test.